**End-to-end evaluation in the Claude Cookbook RAG guide**

The end-to-end evaluation in the Claude Cookbook guide "Retrieval augmented generation" (published July 2, 2024) scores a retrieval augmented generation (RAG) system over 100 questions, using a model as judge. For each question, the judge compares the system's Generated Answer with a reference called the Correct Answer. It writes its reasoning in an `<explanation>` element and a true or false verdict in `<is_correct>`, and wraps both in `<content>` tags:

```
<content>
<explanation>The Generated Answer is correct. ...</explanation>
<is_correct>true</is_correct>
</content>
```